The business-pulse output template in Anthropic's Small Business plugin begins each report with a dated title and an overall status line. The status is green, yellow or red and is followed by a one-line summary. The title line in the template reads:

```markdown
# Business Pulse — {{Day, Month Date, Year}}
```

After this opening, eight sections follow in a fixed order: TL;DR, Cash & Finance, Revenue & Sales, Pipeline, This Week, Watch List, #1 Priority and Appendix. Text in double braces is a placeholder to be replaced with a computed value.